**Could you show me a skeleton for the top of a long API reference file that I'm bundling with an Agent Skill? I never know how to start these.**

Follow Anthropic's example: a title, then a `## Contents` bullet list, then `##` headings whose names match the bullets.

```markdown
# API Reference

## Contents
- Authentication and setup
- Core methods (create, read, update, delete)
- Advanced features (batch operations, webhooks)
- Error handling patterns
- Code examples

## Authentication and setup
...

## Core methods
...
```

The five bullets cover authentication and setup, core methods, advanced features, error handling patterns and code examples, and some add a short parenthetical naming what is inside. This structure is recommended for reference files longer than 100 lines. Even when Claude previews only part of the file, it sees everything on offer and can read the whole file or go to one heading.